**Detail levels and server grouping in progressive discovery**

"Offer multiple detail levels" and "group tools by server" are two implementation guidelines for progressive discovery, the Model Context Protocol (MCP) host pattern that loads tool definitions into the model's context only as needed. Under the first, the host lets the model choose between name-only, name-and-description, or full-schema responses. Under the second, the host presents tools organized by the server they come from, so the model can reason about related capabilities.